**My viewport is 1280 wide. Could a browser tool call with `x` of 1500 ever reach my code, or does something upstream catch it?**

It can reach you. For Claude's browser use tool (`browser_toolset_20260801`), input bounds and output conventions are stated to Claude, and the Claude API does not enforce them. Your executor, the code that runs each call, has to validate inputs and apply the conventions itself. Coordinates are viewport pixels with the origin at the top left of the page, so a Python check can be short:

```python
def in_viewport(target, width, height):
    return 0 <= target["x"] < width and 0 <= target["y"] < height
```

If you downscaled the screenshot before returning it, scale the coordinates back up by the inverse of your factor before dispatching them.